**Q: Do I have to pull everyone's Standard or Premium seat and re-invite them to get the new Claude Enterprise seat? I'm dreading it.**

No, admins don't need to reissue seats. During the Claude Enterprise seat migration, Anthropic converts Standard and Premium seats in place, so each one becomes a Claude Enterprise seat where it sits. You don't re-send any invites, and you don't manually remove seats and add them back. What remains for you is verification after the flip, such as spot-checking in Organization settings → Members that users are assigned the Claude Enterprise seat.